The **Repositories** setting on a Slack channel's Claude Tag Configure page lets a channel manager add repositories beyond those that the organization's bundles already grant the channel. A bundle is a set of credentials, domain entries, repository grants and plugins. There is a limit: the manager can add a repository only if their own GitHub account is an admin of it. Channel managers are an Enterprise plan feature, giving a non-Owner member the ability to set up Claude in specific channels.